**Worked example: the input that an Agent Proxy request hook receives**

A session runs a Git fetch through the self-hosted Agent Proxy, which has a request hook installed (the `request` executable that runs before Anthropic's check). The proxy launches the hook as the proxy's account, with no shell, no arguments and `/` as the current directory. The request arrives on standard input in HTTP/1.1 form, starting with this line:

```
GET https://git.example.com:443/org/repo/info/refs?service=git-upload-pack HTTP/1.1
```

The target is in absolute form, so scheme, host and port are all present. Hosts are lowercase with no trailing dot, and an international name appears in punycode (`xn--`). Query values are the real ones, even for parameters that are redacted in the checks sent to Anthropic.

`Host` comes next, followed by the session's headers. `Proxy-Authorization` is absent, as is any header listed in `SELF_HOSTED_AGENT_PROXY_STRIP_HEADERS`. `Authorization` and redacted headers keep their real values. A header that the session repeated shows up on one line, carrying the value the proxy forwards.

Suppose the next request has a body. It follows an empty line and is cut at the limit in `SELF_HOSTED_AGENT_PROXY_HOOK_MAX_BODY_BYTES`. That cut affects the hook only; the destination still gets the full body. A chunked body is delivered as one chunk and has no `Content-Length` header, so a rule that inspects bodies has to read one regardless of that header. Headers and body should be taken with one command after the request line, since a later read can miss them. When the body is too slow to arrive, the proxy returns 503 and never starts the hook.

Beyond standard input, the hook has `PATH=/usr/local/bin:/usr/bin:/bin`, `CLAUDE_AGENT_PROXY_REQUEST_ID` and `CLAUDE_AGENT_PROXY_BODY_TRUNCATED` (`1` or `0`). It is not handed the session's credential.